`page` is the optional query parameter that paginates List project attachments in the Claude Compliance API. Its value is the `next_page` field of the current response, passed along in the next request. The response's `has_more` boolean says whether more records exist beyond the current result set.

```
GET /v1/compliance/apps/projects/{project_id}/attachments?page=<next_page value>
```

The token is an opaque string. Clients should not parse or interpret its contents, because the format may change without notice.